**Can I create the Claude authorization request now and have the customer's admin approve it tomorrow?**

It will have expired by then. In Claude Platform OAuth (beta), the `request_uri` that the pushed authorization request (PAR) endpoint returns is valid for 10 minutes and one use. The rest of the flow is timed as well:

| Item | Lifetime |
| --- | --- |
| Authorization code | 5 minutes, single use |
| `access_token` | Up to 1 hour |
| `refresh_token` | Up to 1 year from the code exchange |

Refreshing doesn't push that one-year limit back, since it's counted from the original code exchange. Avoid hard-coding these numbers where you can: when a response includes `expires_in` or `refresh_token_expires_in`, take the lifetime from that field.